**Choosing a hostname for the SPIRE key endpoint**

Must the host that publishes SPIRE's signing keys be named after the workloads' SPIFFE IDs? It does not have to be. In `discovery`-mode Workload Identity Federation, Anthropic retrieves keys from an address like `https://oidc-discovery.prod.example.com`, which is called the issuer URL. Workload identities in the token's `sub` claim fall under a prefix like `spiffe://prod.example.com`, which is called the trust domain. Because these are separate settings with separate jobs, a team connecting SPIRE to the Claude API can give the issuer URL a hostname that differs from the trust domain.